**Confirming a tool call in Managed Agents: `tool_use_id` is the `toolu_...` value, right?**

No. In a Claude Managed Agents `user.tool_confirmation` event, `tool_use_id` takes the ID of the tool-use event itself, `event.id`, which typically looks like `sevt_...`. A `toolu_...` ID is the wrong value here, despite the field's name. In TypeScript, where `event` is the `agent.tool_use`, `agent.mcp_tool_use` or `agent.custom_tool_use` event that arrived with `evaluated_permission === 'ask'`:

```ts
await client.beta.sessions.events.send(session.id, {
  events: [{
    type: 'user.tool_confirmation',
    tool_use_id: event.id, // typically sevt_...
    result: 'allow',
  }],
})
```

Copy the ID straight from the event you are answering.